The terminal has gone quiet after a long sequencing analysis, and a visiting scientist can't tell whether the job finished properly or stopped early. He wants a quick check before opening any result files. Step 6 of the nextflow-development skill, Verify Outputs, answers this. The skill belongs to the bio-research plugin in Anthropic's knowledge-work-plugins repository and runs nf-core pipelines through Nextflow. It checks completion with two commands:

```bash
ls results/multiqc/multiqc_report.html
grep "Pipeline completed successfully" .nextflow.log
```

The first command looks for the report file `multiqc_report.html` under `results`, the output directory that the skill's run command sets with `--outdir results`. The second searches the log file `.nextflow.log` for the exact message "Pipeline completed successfully". If the run turns out to have failed, the skill resumes it with `nextflow run nf-core/<pipeline> -resume`.